**Q: My long-running Claude API agent compacts its history now and then. I'd like to lower top-level `effort` partway through. Should I do it on the call that kicks off compaction?**

One request later. Changing top-level `effort` restarts the prompt cache, and so does changing the model, since caches are per-model. The cheap place for such a change is a point where the cache is already going to break. With compaction, that point is the first request after the compaction, not the request that triggers it. The other good boundary is between conversations. If neither is near, a change made mid-stream throws away a warm cache, so hold it until the next of these points where you can.